**Q: Claude Code says "This session belongs to another account." The transcript is on my own laptop, so surely it doesn't matter which login I continue with?**

It does matter. The message means that your sign-in changed after the conversation started. Claude Code shows one of three wordings: "This session belongs to another account", "This session belongs to another organization", or "This session belongs to another workspace".

If you stay on your current sign-in, that account receives the conversation's history, and the history includes files that Claude read during the session. The dialog therefore asks you to choose a sign-in. To go back to the original one, select **Change login** and log in to the account and organization listed in the **Started as** row.